A `PermissionRequest` hook in the Claude Agent SDK for TypeScript can rewrite a shell command, and version 0.3.328 changed how that rewritten command is sandboxed. The permission check of the rewrite itself now decides the sandbox. As a result, a rewrite that is excluded from the sandbox runs outside it. The `canUseTool` callback was unchanged by that release.